# Case study: one organization, five periods, and the leaf index

An imaginary organization enrolled in Access Transparency before Anthropic introduced the transparency log, a beta, tamper-evident record of those events read through the Compliance API. It later un-enrolled and then re-enrolled. The table shows what to expect from `transparency_log_leaf_index`, the integer position of an event's leaf (its entry in the log), on events from `GET /v1/compliance/activities`.

| Period | Index on events |
| --- | --- |
| Before enrollment | Absent |
| Enrolled, log not yet created | Absent |
| Enrolled, log exists | Present |
| Between un-enrollment and re-enrollment | Absent |
| After re-enrollment | Present |

The table applies to `anthropic_access` and `cmek_preserve` events only. No other activity type carries the field in any period.

The three "absent" rows come from the only two causes: the organization was not enrolled, or the event was recorded before the log was created. In those rows the key is missing from the JSON rather than set to `null`, though a robust verifier handles both forms identically.

The "present" rows follow from ordering. With the log in place and enrollment active, an event is appended first, receives its index at that moment, and is served afterward. Should a fault stop the feed from obtaining the index, the event arrives late instead of arriving bare. Nothing is lost, and the event appears with its index once the fault is remediated. An index-less event in those rows is therefore not expected.

"Present" still does not mean "committed." The index is a pointer, and it is not part of the leaf's fields. Verify inclusion before relying on it. Escalate if the inclusion proof remains unavailable long after a covering checkpoint (a signed statement that commits to the log's entries) should have been published.